**A pairing session: streaming build logs from a Ruby agent**

Mara was writing a Ruby agent with async tools on the Claude Messages API, where a slow call is answered at once with a `tool_result` whose `status` is `"running"`. Dev knew the sample Python loop based on the docs tutorial "Build an async tool loop".

**Mara:** I added `?sdk_languages=ruby` to the tutorial's URL and pasted the five parts into one file, in order. It runs, but Claude gets no build output until the end.

**Dev:** That's expected. The tutorial has the program in eight languages: Python, TypeScript, C#, Go, Java, PHP, Ruby and Rust. It leaves out the same things as the Python sample, and progress updates are one of them.

**Mara:** Where would you start?

**Dev:** With the code that waits for results and collects them. In the Python sample that's `take_finished`. It only handles calls that finish, so it has to collect new output from running calls as well. After that, the code that adds results to `messages` changes too. The sample calls it `add_results`.

**Mara:** That one looks easy. I'll branch on `status`.

**Dev:** It won't work. A call's first running result and a progress update have the same `status`, so your code needs some other way to know which is which.

**Mara:** Anything else that could hide information, this time from my user?

**Dev:** Check what your program prints. The Python sample prints only `text` blocks, so when Claude's text comes back as a `thinking` block, the user doesn't see it.